Choosing `permission_policy: { type: "auto" }` for a Claude Managed Agents agent does not remove the need for an approval branch. Under `auto`, a call for which no determination was reached is held for the client's decision, and the `always_ask` policy holds calls in the same way. TypeScript code recognizes a held call on the beta session event stream when an `agent.tool_use` or `agent.mcp_tool_use` event has `evaluated_permission` equal to `"ask"`.

```typescript
if (
  (event.type === "agent.tool_use" || event.type === "agent.mcp_tool_use") &&
  event.evaluated_permission === "ask"
) {
  console.log(`Waiting for a decision on ${event.id}`);
}
```